# Upgrade timeline: Claude Code 2.1.49 to 2.1.63

This timeline is for someone updating Claude Code from a mid-February 2026 build who wants to know when everyday features arrived.

**February 19, 2026, version 2.1.49.** Background agents became easier to declare and to stop. An agent definition could set `background: true` to always run as a background task, and Ctrl+F was added to kill background agents, guarded by a two-press confirmation.

**February 24, 2026, version 2.1.51.** External builds received the `claude remote-control` subcommand, enabling local environment serving for all users. Tool results, the output that tools hand back to Claude, began being persisted to disk once they exceeded 50K characters; the earlier limit was 100K. The change cut context window usage and improved how long conversations could continue.

**February 25, 2026, version 2.1.58.** Remote Control was expanded to more users.

**February 26, 2026, version 2.1.59.** The `/copy` command appeared. With code blocks present in a response, it opened an interactive picker offering individual blocks or the full response.

**February 28, 2026, version 2.1.63.** Three additions landed together:

- `/simplify` and `/batch` joined Claude Code as bundled slash commands.
- The `/copy` picker gained "Always copy full response", which made future `/copy` commands skip the picker and take the entire response.
- HTTP hooks were introduced. A hook is an action tied to a session event, and this kind can POST JSON to a URL and receive JSON back instead of running a shell command.